**Our managed settings pin `model` in Claude Code. I assumed managed beats everything, but a colleague launched with `--model` and got something else. What's the actual order?**

For a single session, `--model` ranks first and the `ANTHROPIC_MODEL` environment variable second. Both override the `model` setting, even when that setting is managed, which explains your colleague's result. Below the `model` setting sits `ANTHROPIC_DEFAULT_MODEL`, which Claude Code consults only if nothing else has selected a model.

To restrict what people can choose, use `availableModels`, the allowlist of models that can be named. That list still applies to a model picked through `--model` or `ANTHROPIC_MODEL`.